**Q: Rewriting a C# quiz tool. On Claude Opus 4.5 a token limit of 1 was enough for the letter. What limit and prompt suit `claude-opus-5-6`?**

Use 1024. The old request relied on a prefill, a final `assistant` message that you wrote, so `max_tokens=1` covered the single letter. `claude-opus-5-6` accepts no prefill and has thinking on by default, and thinking tokens count toward the limit. The Claude Messages API field `max_tokens` is `MaxTokens` in C# and Go, and `maxTokens` in Java and PHP.

To keep explanation out of the reply, put this in the system prompt (`System` in C#):

```text
Answer with only the letter of the correct option. Work it out in your thinking first. The reply is plain text with no Markdown and holds nothing but the answer.
```